**Q: We haven't connected an ERP to anything, so I figure the financial-statements skill in Anthropic's finance plugin is useless to us until we do. True?**

No, a connection isn't required. When no data source is connected, the financial-statements skill in Anthropic's knowledge-work-plugins repository tells Claude to suggest connecting an ERP or data warehouse to pull data automatically, and also to offer manual routes: pasting trial balance data, uploading a spreadsheet, or providing income statement data.

The skill then has Claude ask you for three inputs:

- current-period revenue and expense data, by account or category
- comparison period data (prior period, prior year and/or budget)
- any known adjustments or reclassifications